**Q: What does Kodif's CEO mean by calling support data a "mirror"?**

Chyngyz Dzhumanazarov, co-founder and CEO of the support automation platform Kodif, argues that tickets reveal what is happening across a company and not only in its support department. In Anthropic's case study on Kodif's use of Claude, he said: "There's no such thing as customer service data. Customer service data is a mirror reflecting the state of your whole business." He added that Kodif is changing the narrative, so that customer support "can be more than a cost center—it can be a source of insights and revenue."